**Q: Our ERP and MES spell the same part number differently. How does Claude for Manufacturing line them up, and does it overwrite what we had?**

It does not overwrite anything. Step 4 of the `data-consolidate` skill, part of the Claude for Manufacturing plugin in anthropics/claude-plugins-official, runs each key through a normalization ladder, a series of cleanup rules applied in a fixed order:

1. trim
2. case
3. punctuation
4. leading zeros
5. revision suffix

Keys are compared on the normalized form, while the original value is stored verbatim. Every normalization that fires is logged and reportable, so you can see which rule produced a match. The ladder itself, the six keys and the source of truth for each are set out in the skill's `reference/join-keys.md`.